Code review at a weather-alerts app flags a Go pull request. The new function loops over the company's Anthropic organization members, then returns success unconditionally, and the reviewer asks how a failed fetch would ever be noticed.

The function uses the Admin API, Claude Platform's organization-management interface, through the Go SDK's auto-pager: an object that requests further pages as the loop advances. That loop has three parts. `for users.Next()` moves forward, `users.Current()` reads the item, and `users.Err()` is checked once the loop is over. The pull request omitted the third:

```go
users := client.Beta.Organization.Users.ListAutoPaging(ctx, anthropic.BetaOrganizationUserListParams{Limit: anthropic.Int(10)})
for users.Next() {
	user := users.Current() // ...
}
if err := users.Err(); err != nil { /* handle */ }
```

Go SDK releases from August 26, 2026 on include the Admin API.